An engineer who wants the tunnel to appear as part of the install, with no separate creation step in the Claude Console or the API, has an option in the research preview of MCP tunnels on Claude Platform. Both of those routes remain available for making a tunnel to private Model Context Protocol (MCP) servers. The install-time route is the setup hook in the Helm chart.